**List Skills on Claude Platform on AWS**

On Claude Platform on AWS, the beta List Skills endpoint (`GET /v1/skills`) is served from the regional host `aws-external-anthropic.$AWS_REGION.api.aws`. The request is signed with AWS SigV4 through curl's `--aws-sigv4` option, using the access key ID and secret access key given to `--user`. It also sends the session token in `x-amz-security-token` and the workspace ID in `anthropic-workspace-id`.

```bash
curl https://aws-external-anthropic.$AWS_REGION.api.aws/v1/skills \
    -H 'anthropic-version: 2026-10-21' \
    --aws-sigv4 "aws:amz:$AWS_REGION:aws-external-anthropic" \
    --user "$AWS_ACCESS_KEY_ID:$AWS_SECRET_ACCESS_KEY" \
    -H "x-amz-security-token: $AWS_SESSION_TOKEN" \
    -H "anthropic-workspace-id: $ANTHROPIC_AWS_WORKSPACE_ID"
```